Slipping an extra event into the middle of an already verified Access Transparency history is not possible, because additions go only at the end. Erasing or editing a committed event, or presenting a history that differs from the earlier one, makes the check against a checkpoint the organization kept fail. The fields of an event that make up its leaf (its log entry) can also be matched to Anthropic's commitment byte for byte. These properties are what the beta transparency log on Claude Platform proves.